The platform team at a bike-share company groups IAM roles by vendor, so a monitoring role for the Claude safety-data bucket is about to get `anthropic-efs-` in its path. That choice would get the role refused.

The bucket belongs to customer-owned storage, part of Enterprise Frontier Safeguards (EFS, in beta) on Claude Platform, and its setup file attaches a bucket policy with four effects. It denies permanent deletes of object versions under `slab/`. It refuses requests without TLS. It lets Amazon S3 deliver the inventory reports. It also refuses every IAM role whose name starts with `anthropic-efs-`, except the roles of that setup.

Because of the last rule, `anthropic-efs-` has to stay out of both the names and the paths of the team's own roles. That includes the role that deploys the setup file.